**Will switching to the one-field setup get around the minimum prompt size?**

*Some of my prompts are too short to cache with block markers. Hoping automatic mode is more lenient, or cheaper.*

Neither. Claude's automatic caching (a single top-level `cache_control` field) runs on the same infrastructure as explicit cache breakpoints (`cache_control` on individual blocks). Four things apply identically to both:

- pricing for cache writes and reads
- minimum token thresholds
- context ordering requirements (the prefix is `tools`, then `system`, then `messages`)
- the 20-block lookback window, in which the system checks at most 20 positions per breakpoint for an earlier cache entry

What changes is who places the breakpoint: in automatic mode, the system puts it on the last cacheable block. Automatic caching isn't available on Amazon Bedrock (`bedrock-runtime`).